# Checklist: adding a tool to a Claude subagent loop

Suppose you want subagents in Anthropic's Python orchestration-mode example to have a third tool besides bash and `report_findings`. A subagent here is a nested Claude API agent loop that handles one subtask of a parallel fan-out. Keep these behaviors intact while editing.

- [ ] **The request lists the tools.** The loop calls `client.messages.stream(...)` in a `with` block with `max_tokens=64000` and `tools=[BASH_TOOL, REPORT_TOOL]`. The new definition joins that list.
- [ ] **The assistant turn is stored first.** The message from `stream.get_final_message()` has its `response.content` appended to `messages` under the assistant role.
- [ ] **Tools run only on `tool_use`.** A `pause_turn` leads straight to another request. Any other `stop_reason` returns the joined text blocks, with a truncation warning for `max_tokens`.
- [ ] **The dispatch has a case for the new name.** Without one, the call falls to the default branch and gets "unknown tool: <name>" marked as an error.
- [ ] **Every `tool_use` block gets a `tool_result`.** Each has `tool_use_id` equal to `block.id`, plus `content` and `is_error`.
- [ ] **Results travel together.** They go back as one user message, unless `report_findings` was called, in which case the report is returned.

```python
match block.name:
    case "report_findings":
        report = json.dumps(block.input, indent=2)
        output, is_error = "Findings recorded.", False
    case "bash":
        output, is_error = handle_bash_block(block)
    case _:
        output, is_error = f"unknown tool: {block.name}", True
tool_results.append(
    {
        "type": "tool_result",
        "tool_use_id": block.id,
        "content": output,
        "is_error": is_error,
    }
)
```

This fragment sits inside a loop over `response.content` that skips blocks whose type is not `tool_use`. After that loop, the results are sent:

```python
if report is not None:
    return report
messages.append({"role": "user", "content": tool_results})
```